**`claude-code` and `claude-code@latest` Homebrew casks**

`claude-code` and `claude-code@latest` are the two casks that Homebrew offers for Claude Code. The `claude-code` cask tracks the stable release channel. That channel is typically about a week behind and skips releases with major regressions. The `claude-code@latest` cask tracks the latest channel, which receives new versions as soon as they ship. Neither Homebrew cask auto-updates.